One hundred billion tokens a month was the processing volume that Justin Watts, Distinguished Engineer at TELUS, gave for the company's multi-model generative AI platform. Watts said that staff offered several AI models there overwhelmingly chose Anthropic's Claude, which was preferred for some of the most complex and creative work at TELUS. The platform in question is Fuel iX, and the remarks appear in an Anthropic customer story.